**Working with one member of one workspace**

To act on a single member of a workspace, the Claude API addresses that member at `/v1/organizations/workspaces/{workspace_id}/members/{user_id}`. Retrieving the member is a `GET` request named Get Workspace Member. Changing the member is a `POST` request named Update Workspace Member. Deleting the member from the workspace is a `DELETE` request named Delete Workspace Member. The URL stays the same for all three operations.